**`ant`: three installers and a version check**

`ant`, the CLI that carries a prebuilt worker for Claude Managed Agents self-hosted sandboxes (beta), installs in any of three ways:

```bash
# macOS, Linux, WSL
curl -fsSL https://platform.claude.com/install/ant.sh | sh
# macOS
brew install anthropics/tap/ant
# from source
go install github.com/anthropics/anthropic-cli/v2/cmd/ant@latest
```

The source build requires Go 1.26.11 or later and writes the binary to `$(go env GOPATH)/bin`, a directory that has to be on `PATH`. Run `ant --version` to check the result. Windows users can run the curl command inside Windows Subsystem for Linux (WSL). After signing in inside WSL, run your code there too so it finds the sign-in.